**Troubleshooting: a member's instructions are missing from Compliance API user preferences**

*Symptom.* An employee says they saved instructions for Claude, yet `GET /v1/compliance/organizations/{org_uuid}/user_preferences` (beta, Claude Enterprise organizations only) omits them or shows `null`.

*Check whether paging stopped early.* A page from this endpoint may contain fewer items than `limit`, or zero items, while further pages remain. Continue until `next_page` comes back `null` and `has_more` is `false`.

*Look the person up directly.* The default list skips members who have neither value set and members whose instructions are withheld. Pass `include_unset=true` to see every current member, and put the person's ID in `user_ids[]`, which accepts as many as 10.

*Consider withholding.* Both `conversation_preferences` and `cowork_global_instructions` are held back for a member in any of three situations. The first two involve a domain claim, which asks people to move their personal account's data into an organization or start fresh without it.

1. The member picked the fresh start in a domain claim.
2. The member let a domain claim's response deadline pass.
3. The member began moving personal account data into an organization before September 1, 2026 (UTC). This applies whether or not a domain claim was involved, and whether or not the move completed.

The organization involved need not be yours, and it can sit outside your parent organization.

*What to expect afterward.* Saving new instructions does not change the result: the member stays absent by default and shows `null` in both fields under `include_unset=true`. The response gives no way to separate withheld from unset, so neither an absence nor a `null` proves that the member has no instructions.